**Using another Remote Control spawn mode for a single run**

A developer who wants one Remote Control server run in a different spawn mode than the project's saved one needs the `--spawn <mode>` flag of Claude Code's `claude remote-control` command. The flag selects the mode for that one run. The sign that a saved mode is in effect appears at startup: the words `saved for this folder` on the `Spawn mode` line mean an earlier choice for the project is being reused.

```
claude remote-control --spawn same-dir
```